`CLAUDE.md` is the project context file that Claude Code prepends to every turn. Its dollar cost is lower than its raw line count suggests, because prompt caching bills the turns after the first at the much cheaper cache-read rate. Caching does not shrink its footprint, however. On each message the file still occupies space in the context window, which is the maximum amount of text the model can consider at once. For that reason `CLAUDE.md` should be kept lean.